**How to respond when a customer's Enterprise Frontier Safeguards status changes**

A platform that offers Enterprise Frontier Safeguards (EFS) to its own customers has to watch each customer's approval, because Anthropic can withdraw it and then refuse that customer's requests in a workspace with EFS on. Ending EFS for a customer involves actions such as moving the customer's traffic, removing the eligibility mark, or deleting the customer's user profile, and each of these connects to something the platform reads during routine checks.

1. Retrieve each customer's user profile on a schedule and read `programs.efs` (`Programs.Efs` in C# and Go).
2. If `programs.efs.status` is `rejected`, move that customer's traffic off EFS. A customer who gets zero data retention (ZDR) instead of EFS is handled differently: the rules for stopping ZDR apply in place of this step.
3. If `programs.efs` is `null` (`None` in Python and Rust, `nil` in Ruby, `Optional.empty()` in Java), check whether you removed the customer's eligibility mark. After a removal, the empty value is expected. Without one, treat it as a customer who has no status and troubleshoot it.
4. If a feature you rely on is `inactive` and you didn't remove the mark, ask your Anthropic account team. The ZDR exception from step 2 covers this case too.

Status change events can prompt an earlier check, but they don't report every change. Keep the scheduled retrieval running even after you subscribe to them.